On match days, a football-commentary bot sometimes gets an error from the Claude API and then succeeds on a retry. Its developer turns on the most detailed logging in the Anthropic TypeScript SDK to read those errors, but their bodies are missing.

```typescript
const client = new Anthropic({ logLevel: "debug" });
```

This is expected. At `'debug'`, the SDK logs HTTP requests and responses, including headers and most bodies. It leaves out three kinds of body:

- File uploads and downloads
- Streamed responses, except an event that the SDK can't parse
- Error responses that the SDK retries

The bot's retried errors fall into the third group.

What does get logged deserves care. The SDK redacts some authentication-related headers, such as `authorization` and `x-api-key`, but sensitive data in request and response bodies might still be visible. These messages are meant for debugging only.